`Plan: 42 to add, 0 to change, 0 to destroy.` is the line that the first `terraform apply` of `customer-bucket-setup-gcs.tf` must show before you type `yes` at `Enter a value:`. That file sets up Google Cloud customer-owned storage for Enterprise Frontier Safeguards (beta). With any other plan, type `no`, download the file from the Claude Console again over the old copy, and rerun `terraform init` and `terraform apply`. Contact your Anthropic account team if the plan still differs.